**Inspecting the assembled context of the guided demo agent**

When you enable tools, sub-agents or memory in the Agent SDK workshop's guided demo, the Claude Agent SDK for Python assembles a larger system context from your `config.py` settings. You can print that context in full, including hooks, sub-agent definitions, the allowed tools and the prompt, and compare it stage by stage to watch it expand. The printout answers the question of what exactly the model sees, and it comes from adding a flag to the demo command:

```bash
./workshop demo --show-prompt
```